**Q: We're an agency running several client brands, each on its own Agility instance under our account. Am I right that one chat can move between them with the Agility CMS connector?**

Yes. The Agility CMS MCP server, listed in the Claude marketplace, works across multiple Agility instances under one account. Its listing names agencies and enterprises with several brands as the case this serves: they can switch contexts in a single conversation. The stated condition is that the instances sit under one account. Access follows that account too, because the server signs in with OAuth 2.0 against your existing Agility account and inherits the permissions you already have.